**Some of our Claude API calls from C# come back with `StopReason` set to `"refusal"` and nothing else happens. Is something misconfigured?**

Nothing is broken. A refused request simply stops there unless you have opted in to refusal fallbacks, which let a different model serve a request that the first model declined.

The Anthropic C# SDK gives you two ways to opt in:

1. The server-side `Fallbacks` request parameter. It is a beta, sent on the beta messages call with `Betas = ["server-side-fallback-2026-07-01"]`, and documented only for the Claude API and Claude Models on Google Cloud (Anthropic managed).
2. `BetaRefusalFallbackHandler`, placed in the client's `Handlers`, for other platforms. A `claude-sonnet-5-5` request that sends `between_tools` can't use it.

With the server-side `"default"` form, refusals in categories without a recommended fallback still stand.